A mobile developer named Tomás spins off a public Slack channel for a single bug fix, starting it from his team's main channel. He wonders whether he must ask someone to set up the build tools again before Claude can work there.

He doesn't need to. In Claude Tag, a code channel is a Slack channel dedicated to one piece of work, and a public code channel with no **Environment** setting of its own uses the **Environment** setting of the channel it was started from. An environment carries the setup script, environment variables, and network access level for Claude's sandbox, so the parent channel's choice follows the work. If the new channel needs something different, an Owner can choose an environment on that channel's page, under **Sessions** on the **Advanced** tab. One exception applies: when a guest puts Claude on channel-only access, sessions run on the standard environment.